**Q: I'm new to Claude Code and the answers are weaker than what my coworker gets. How can I tell which model I'm even talking to?**

Type `/model` in your session. It confirms which model is active, and it is one of the first checks when quality seems low without any error message.

Two things can leave you on a smaller model than you meant to use. One is an earlier choice you made with `/model`. The other is an `ANTHROPIC_MODEL` environment variable. The same command also reveals a move to a fallback model caused by an unavailable default on Amazon Bedrock or Google Cloud's Agent Platform, or by automatic model fallback on Fable models, Opus 5.5, Sonnet 5.5, and Opus 5.